Starter rubrics let a developer use outcomes in Claude Managed Agents (beta) before polished grading criteria exist. An outcome is a task graded against a rubric, and the starter version comes from the task description: 5-10 concrete criteria on format, required content and quality floor, commented as a draft to tune. A missing rubric is never grounds for dropping the outcome.

```python
# Python: starter rubric, tune before relying on it
RUBRIC_MD = """
- Output is a CSV file
- First row is a header
- CSV has a numeric `price` column
- Every row has a product name
- No duplicate rows
"""
rubric = {"type": "text", "content": RUBRIC_MD}
```